`low`, `medium` and `high` are three effort levels that shape adaptive thinking, in which Claude decides on each Claude Platform request whether to reason and how much.

| Effort | Thinking behavior |
| --- | --- |
| `low` | As little as possible, skipped where speed matters most |
| `medium` | Moderate, and can be skipped on routine questions |
| `high` | Used on most requests that gain from it, and deep on complex ones |

None of these levels guarantees a thinking block.